**Telling token counting failures apart**

Many different failures of the Claude API's beta token counting endpoint, `POST /v1/messages/count_tokens`, share HTTP status 400, so the status alone does not identify which one occurred. A more specific code, for example `compaction_block_misplaced` or `media_processing_failed`, is written into the response body, and error handling code reads it from `error.details.error_code`. Handlers should still allow for the API's general HTTP errors, which this endpoint can return as well.